**The model check for `thinking` blocks**

The model check is a Claude API test that decides whether the current model can read a given `thinking` block at all. It is separate from the preserved-thinking conversation check, which compares the `system` prompt, the set of `tools` and the earlier messages against the record in the block's `signature`. On preserved-thinking models such as Claude Fable 5.1, Claude Mythos 5.2 and Opus 5.5, the `signature` also records which model produced the block. The model check matters when a conversation switches models partway through.